**Sending a workspace ID on more endpoints from the TypeScript AWS package**

More API endpoints could be sent a workspace ID from Anthropic's TypeScript package for AWS as of 2026-09-04. A project still on 0.6.0, dated 2026-06-30, predates this wider endpoint coverage. The release that extended workspace ID support was version 0.7.0 of the AWS SDK package in the `anthropic-sdk-typescript` repository, and it was that version's only feature.